**Calling Claude from an Apple device without shipping a key**

App Attest is a way to authenticate iOS and macOS apps that talk to the Claude API directly from the user's device. It builds on Apple's service of the same name, which lets each installed copy of an app demonstrate that it is a genuine, unmodified build. Once an installation has shown that it matches the app a developer registered, Anthropic gives that device a short-lived access token, and the usage lands on the developer's workspace bill. The app binary contains no API key, and the developer has no proxy server to run.

The exchange has three steps, and it happens the first time the app uses Claude on a given device. The app asks Anthropic for a challenge. It then attests the device using Apple's `DCAppAttestService`. Finally, it trades the verified attestation for an access token.

Developers do not implement those steps themselves. Apps reach App Attest through Claude for Foundation Models, a Swift package hosted at github.com/anthropics/ClaudeForFoundationModels, which carries out the flow automatically and fetches a fresh token when the old one runs out. The package is in beta: it needs the OS 27 betas, and its APIs might change while the beta lasts.

The resulting token is deliberately narrow. It is scoped to one workspace, it lasts 1 hour, and it permits only two operations: sending messages and counting tokens. The method also applies to a single destination, since App Attest authentication works only for requests that the app sends to the Claude API at `api.anthropic.com`.